Higher effort, specifically `high` or `xhigh`, is the way to fix shallow reasoning by Claude Opus 4.8 on complex problems, and it is preferred to prompting around the issue. Effort is the parameter that tunes intelligence versus token spend. There is an exception for applications that must stay at `low` effort for latency. Those can add targeted guidance to the prompt:

```text
This task involves multistep reasoning. Think carefully through the problem before responding.
```